**Result events: at most one, matched by ID**

A result event reports the outcome of a tool call in Claude Managed Agents (beta). On the stream of the thread that made the call, there is at most one such event per call. In a session with async tools, where the agent goes on working while calls are open, the result needn't come right after the call's event, because other events can land between them. Position on the stream therefore isn't a safe link, and the client matches each result to its call by ID.